**Q: I just switched on the PowerShell tool in Claude Code. I know Bash `rm` has a list of protected critical paths. Does that same list cover deletes in PowerShell?**

No, PowerShell deletes get their own checks. Once the PowerShell tool is enabled, Claude Code applies dedicated rules to `Remove-Item` and to four built-ins of `cmd`: `rd`, `rmdir`, `del`, and `erase`. Those rules are separate from the critical-path list that governs Bash `rm`, so don't assume that what you know about `rm` carries over. For `Remove-Item`, Claude Code looks at what the command targets. For the four `cmd` built-ins, it checks by default whether they target a system path, such as a drive root or your home directory, and that check requires Claude Code v2.1.283 or later.